An admin who wants to let members use their subscription in Claude Code, but finds no option for enabling access, should write to Anthropic support (support.claude.com). Members who aren't admins can request Claude Code access from the admin, or switch from the subscription to a Console API key. These are the recovery steps for the error that begins "Your organization has disabled Claude subscription access for Claude Code".